`td-dat-family` is the skill in Claude's TouchDesigner plugin that covers operations on the TouchDesigner elements called DATs. Its description lists table data, Python callbacks, parameter execute and CHOP execute. The plugin's marketplace listing states its trigger broadly: "Use when creating or populating any DAT." It is one of the six skills included with the plugin.